**The ten-claim eval set in the Claude API cost guide**

The eval set in the Claude Cookbook guide "Cost Optimization on the Claude API" (August 9, 2026) consists of ten insurance claims, CLM-001 through CLM-010. Each has a human-labeled correct verdict: APPROVE, DENY, FRAUD or SUPERVISOR. The agent's decision on every claim is compared with that label. The set is small because an eval for cost optimization need not be elaborate, and a few representative tasks with known-good answers are enough to catch regressions.